**What does the Enterprise Search plugin's digest collect from file storage and from task-tracking tools?**

Anthropic's Enterprise Search plugin labels these categories ~~cloud storage and ~~project tracker, placeholders for the tools a user has connected. From cloud storage, its digest skill has Claude find documents recently modified or shared with the user, and note new comments on docs the user owns or collaborates on.

From the project tracker, the skill has Claude gather three things: tasks assigned to the user, whether new or updated; tasks completed by other people that the user follows; and comments on tasks the user is involved with.